Duplicate connections to the same stream are a failure that a Zoom RTMS backend must prevent. Such a backend opens WebSocket connections after receiving a webhook such as `meeting.rtms_started`, `webinar.rtms_started` or `session.rtms_started`, and it should not open a second set for a stream it is already handling. The remedy is session tracking: recording each active session and checking that record before connecting. The Zoom plugin in the anthropics/knowledge-work-plugins repository labels session tracking critical in its RTMS lifecycle document.